Desktop automation built on an earlier Haiku model needs its tool definition updated for Claude Haiku 5.5. Finding `computer_20250124` in a Messages API request is the signal that the change is due. Teams on Amazon Bedrock have the option of `computer_20251124`, which that platform accepts. The replacement named for migrations in general is a toolset: `computer_toolset_20260801`.